`@anthropic-ai/bedrock-sdk`, the Anthropic SDK for AWS Bedrock for TypeScript and JavaScript, has two stated gaps in runtime support. It does not support React Native at this time. Under Jest, where version 28 or greater is required, it supports the `"node"` environment, while `"jsdom"` is not supported at this time. Developers interested in other runtime environments can open an issue on GitHub or upvote an existing one.